Selecting a Workload Identity Federation profile through `ANTHROPIC_PROFILE` lets Anthropic's beta Terraform provider (`anthropics/anthropic`) survive the second of the two connections that `terraform apply` makes. The profile saves the access token and has it ready for that second connection. `ANTHROPIC_FEDERATION_RULE_ID` and the other federation environment variables are not a replacement: they fail wherever the Claude API accepts an identity token only once, and GitHub Actions is such a place by default.